**How fast can I create sessions in Claude Managed Agents?**

*Batch job, about 1,000 new sessions to start. What's the cap?*

Create endpoints in Claude Managed Agents (beta, header `managed-agents-2026-04-01`) are limited to 300 requests per minute for each organization. That category includes the endpoints that create agents, sessions, and environments, so session creation falls under it. A thousand create requests exceed one minute's allowance: 1,000 divided by 300 is about 3.3, so spread the batch across roughly four minutes. Because the 300 figure is set at the organization level, leave room for any other service in your organization that creates agents, sessions, or environments while the batch runs. Retrieve, list, and stream calls are read operations and have a different limit of 1,200 requests per minute.